**How a console value of `none` can become `all` on Windows**

Blocking downloads with `none` in the Enterprise Admin Console doesn't hold on every Windows device that runs Claude Desktop. Where the device lacks a machine policy in `HKLM`, anyone with write access to `HKCU` can put `all` in a per-user policy, and that value replaces the console's. The reason is that Claude Desktop treats the per-user policy on such a device as an app-behavior-only policy, which outranks the console for this key. The affected key is `remoteFileDownloads`, which controls downloads from SSH hosts and WSL Code sessions in version 5.1231.0 and later.